Later this year, the penetration testers at a password manager company hope to apply to Anthropic's program for cybersecurity work. This week, a platform engineer at the same company, which sells a Claude-powered help assistant to business customers, wants to connect the staff organization to the customer one.

These two plans interact, so a conversation has to come first. Linking an internal organization (the separate one for staff use of Claude) for Enterprise Frontier Safeguards (EFS, in beta) on Claude Platform can rule out some access levels of the Cyber Verification Program. There is no correcting it by disconnecting afterward, because the link between the two organizations can't be undone, whether the internal organization was created or linked.

Since the company plans to apply for a Cyber Verification Program access level, the engineer asks the Anthropic account team before linking anything.